The Cloze MCP Server, as described in its Claude Marketplace listing, supports four example activities: creating contacts, managing leads, prepping a listing and launching a campaign. The Cloze MCP listing gives these as illustrations of what a user can do with their Cloze data, and it closes the list with the claim that "you can do it all via the Cloze MCP Server."